Hana has just inherited an engineering channel from a lead who moved teams. Claude keeps responding to new bug reports there although nobody tags it, and she doesn't know what it was told to do or by whom. Searching months of channel history is her fallback.

Asking is quicker. Claude Tag lists a channel's standing instructions when asked. These are instructions sent once that Claude keeps acting on, such as trying to reproduce each new bug report in a channel with Respond automatically turned on. Hana can write, "@Claude, what standing instructions does this channel have?" With the list in front of her, she can change an instruction that no longer fits or stop one.